Three goals on AWS map to three Claude offerings. For Messages API calls on infrastructure that AWS manages, use Claude in Amazon Bedrock through `bedrock-mantle`. For agents that run on Amazon Bedrock, look to Claude Managed Agents for Amazon Bedrock. And if you would rather have Anthropic operate the service, with charges handled by AWS Marketplace billing, the offering to choose is Claude Platform on AWS.